`statement_id` is a string field on the Compliance API activity `design_project_statement_accepted`, returned by `GET /v1/compliance/activities`. That activity records a member at a HIPAA organization choosing to move Claude Design projects to claude.ai artifacts after being shown a statement about the move, and `statement_id` identifies which statement it was. New wording receives a new value. An excerpt with other fields omitted:

```json
{
  "type": "design_project_statement_accepted",
  "statement_id": "one-2026-11"
}
```